The `ruled` field on an `answer_box`, the writing-space block in the `k12-lesson-plan-creation` skill's `lesson.json` (anthropics/k12-teacher-skills), controls handwriting lines. By default, K-5 boxes draw ruled lines except in math, which defaults to open space. `ruled: true` draws lines at any grade and is the surface for answers of composed sentences. `ruled: false` gives open space for drawing or model-sketching.

```json
{"type": "answer_box", "ruled": true}
```